**Listing disabled platforms in a TRES Finance organization**

Finding out which blockchain or exchange platforms have collection disabled takes a single read in the TRES MCP GraphQL API: `admin { disabledPlatforms }`. If a user asks this question, Claude is instructed to run that query and lay out the answer as a clean list, with grouping by chain family applied if there are many results. The instruction is a common workflow in the tres-settings-management skill of the TRES Finance plugin for Claude Code.